# How to map automation opportunities in a small business

"Mapping automation opportunities" is an exercise in Claude Academy's AI Fluency for Small Businesses course. It helps an owner find out which repetitive tasks in the business are good candidates for AI automation. The exercise has three parts: audit, categorize and prioritize.

## Part I: Audit your repetitive tasks

Look back over the past week of work and write down 5–10 tasks that felt repetitive or time-consuming. Typical entries include responding to customer inquiries, updating social media, generating invoices, following up with leads and compiling reports.

Record four things about every task on the list:

1. **Frequency.** Does the task come up daily, weekly or monthly?
2. **Duration.** How long does it take each time?
3. **Variation.** Is the response or process mostly standardized, or does it vary significantly from case to case?
4. **Stakes.** What is the consequence if the task is done imperfectly?

## Part II: Categorize by AI-appropriateness

Place each task in one of three categories: "AI can handle", "AI can assist, human decides" or "Human should handle".

## Part III: Prioritize

Pick one task, drawn only from the "AI can handle" or "AI can assist" categories, that would save you the most time if it were automated. Then write a brief sentence explaining why it is your top priority. Weigh the time saved, how often the task occurs and how straightforward the automation would be.